The `id`, `type` and `archived_at` fields appear in the example response of Retrieve a Vault, the beta Claude API endpoint `GET /v1/vaults/{vault_id}` for Claude Managed Agents credential vaults. In that example, `id` starts with the prefix `vlt_`, `type` is the string `"vault"`, and `archived_at` is `null`. An excerpt with those three fields:

```json
{
  "id": "vlt_011CZkZDLs7fYzm1hXNPeRjv",
  "archived_at": null,
  "type": "vault"
}
```